**Which identity providers get a preset in the Claude Console's Connect workload wizard? Half our fleet uses Entra ID and the rest gets its identities from SPIFFE.**

The Connect workload wizard, which sets up Workload Identity Federation for the Claude API, offers five provider tiles: GitHub Actions, AWS, Google Cloud, Microsoft Entra ID and Kubernetes. Picking a tile fills in the issuer URL pattern for you, along with the match fields that the provider's JWTs support. Your Entra ID workloads therefore use the Microsoft Entra ID tile. SPIFFE has no tile of its own, so select **Custom OIDC**, the choice for any other standards-compliant provider. Okta goes through **Custom OIDC** too.